`forms.md`, a file bundled with Anthropic's example PDF Agent Skill, shows that a supporting file can have Claude run a script and choose a path from the outcome. Its first instruction is a check for fillable form fields, run from the directory that holds `forms.md`:

```bash
python scripts/check_fillable_fields <file.pdf>
```

Depending on the result, Claude goes to either the "Fillable fields" or the "Non-fillable fields" instructions. The fillable branch starts with another script, run from the same directory:

```bash
python scripts/extract_form_field_info.py <input.pdf> <fields.json>
```